**Starting an MCP server in a few lines of Python**

Two imports and one assignment are enough for the basic setup of an MCP server that will offer tools to Claude. One import brings in pydantic's `Field` for parameter descriptions, and the other brings in `FastMCP` from the MCP Python SDK:

```python
from mcp.server.fastmcp import FastMCP
from pydantic import Field

mcp = FastMCP("DocumentMCP", log_level="ERROR")
```

These lines require version 1 of the SDK. The `FastMCP` import does not work on version 2, which renamed it, so keep the installed SDK below 2.